A port operator's container-routing service has a fresh token from the company login system. Its developer searches for a separate endpoint that exchanges the token for server access, and a first attempt comes back as `401`.

The token goes directly on the request. Once single sign-on is configured on a self-hosted Claude Managed Agents server, every route that accepts the server API key (the shared key that works by default) also accepts an OpenID Connect (OIDC) token in this header:

```
Authorization: Bearer <token>
```

A `401` response means that the token failed a check. To learn which one, search the server's logs for the line containing `oidc token`, which holds the reason. A `403` points elsewhere: the token's groups match no `roles` entry, and the log line contains `token holds no role`.